**Briefing: Components and Developer Status of the Vocal Remover Plugin**

**Subject.** Vocal Remover is a song-splitting plugin that MegaScenes makes and that is listed in the Claude marketplace at `https://claude.com/marketplace/plugins/vocal-remover`.

**Contents.** Under "What's included", the listing shows two items with similar names. The first, Megascenes Vocal Remover, is the one that connects to megascenes.com. The second is written in lowercase with a hyphen, `vocal-remover`, and it comes with a description of when it should be used.

**When `vocal-remover` applies.** Its description opens with this instruction: "Use whenever the person asks for the vocals to be removed from a song, a karaoke or instrumental version, an a cappella, or a song split into stems." An a cappella is a vocals-only version of a song, and stems are the separated parts of a recording. The description goes on to say that what the person asked for is delivered as a finished file.

**Developer tier.** The plugin's developer tier is "Verified". In the Claude marketplace, a plugin with that tier comes from a developer whose identity Anthropic has verified. The two companies thus have different roles here: MegaScenes made the plugin, and Anthropic verified the developer's identity.

**Names to keep apart.** Vocal Remover is the plugin as a whole. Megascenes Vocal Remover is the included item that connects to megascenes.com, and `vocal-remover` is the included item intended for vocal-removal, karaoke, instrumental, a cappella and stem requests.